The error dashboard for a ski-resort concierge chatbot puts every spending-related failure into one bucket labeled "out of money," so nobody knows whom to call when it lights up. On Claude Platform on AWS, the HTTP status separates two different monthly stops.

- **HTTP 429** comes back when the organization's usage reaches the spend cap of its usage tier. Moving to a higher tier ends it early.
- **HTTP 400** comes back when usage reaches a spend limit that an admin set, for the whole organization or for one workspace. Raising or removing that limit ends it early.

If nobody acts, either stop lasts until 00:00 UTC on the first day of the next month. The team can split its bucket in two: cap failures go to whoever requests a higher tier, and self-set limit failures go to a Claude Console Admin.